Mei-Lin sells catering for office events. This morning her HubSpot connection is throwing errors, and she still needs to decide whom to phone before lunch.

The lead-triage skill in Anthropic's small-business plugin normally pulls HubSpot contacts whose `lifecyclestage` is `Lead` or `MQL` and whose `hs_lead_status` is not `Unqualified`, using the field list in the skill's file reference/hubspot-scoring.md. That filter keeps the list to leads that have not been ruled out.

When HubSpot is unavailable, whether not installed, not connected or erroring, the skill tells Claude not to stop. Claude says plainly that HubSpot is unavailable, asks Mei-Lin for a CSV export or a rough pasted list of leads, and scores that instead. Scoring and talking points run the same way, and the ranked call list comes back in chat plus a file.